**Your bucket and Anthropic's record of it are separate things**

The Amazon S3 bucket belongs to you, and what the Admin API deletes is only Anthropic's entry for it. Under Enterprise Frontier Safeguards (EFS, in beta), that entry can't be deleted as long as your organization's policy still names the bucket; taking the bucket out of the policy lifts that particular block. The entry is called an External Storage, and the Python SDK deletes it by ID:

```python
import anthropic

client = anthropic.Anthropic()

result = client.beta.organization.external_storage.delete(
    "estrg_01SDCCSbTxrXDpWc1phhtcfK"
)
print(result.id)
```